Two colleagues are dividing up review of converted lab files. Anneke, the pipeline engineer, wants to know which problems the automated check already looks for so she can plan her own review around it.

The `validate_asm.py` script in the instrument-data-to-allotrope skill, from the bio-research plugin in Anthropic's anthropics/knowledge-work-plugins repository, examines Allotrope Simple Model (ASM) output:

```bash
python scripts/validate_asm.py output.json
```

It checks six things:

- correct technique selection, such as multi-analyte profiling versus plate reader
- field naming conventions (space-separated, not hyphenated)
- traceability of calculated data through `data-source-aggregate-document`
- unique identifiers for measurements and calculated values
- presence of required metadata
- valid units and sample roles

Validation of unknown values is soft: an unknown technique, unit or sample role produces a warning for manual verification, unless `--strict` is added to treat warnings as errors. Anneke handles those flagged values herself.